Region matters at the very first step of setting up Claude on Microsoft Foundry: the container for your deployments has to be located in an Azure region that offers your chosen model. You can reuse a container you already have, build a new one by following Microsoft's instructions, or let one be made automatically by creating a Foundry project. That container is the Foundry resource, and you create or select it in the Foundry portal (https://ai.azure.com/).